**Asynchronous content removal after a Code Artifact delete**

A Code Artifact's content may not be fully removed at the moment a delete request succeeds. Removal finishes asynchronously, and the 200 response confirms only two things: the deletion has been initiated, and the Artifact has been claimed. This is how the Claude Compliance API's Delete Code Artifact endpoint, `DELETE /v1/compliance/apps/code/artifacts/{artifact_id}`, reports success for its irreversible deletion.